A data scientist left a long Claude Code conversation on a macOS workstation and wants to carry on from her laptop. She assumes that clicking it in a list is a harmless preview until she types something.

In Claude Desktop on Amazon Bedrock, `/resume` in an SSH session on a Linux or macOS host lists saved sessions, and selecting one already moves data. Before she sends anything, Claude Desktop copies the whole conversation to Claude Code's store on her device, as it does for every SSH session. The conversation's subagent files come along, and so does every `agent-*.jsonl` file in the same project folder, which Claude Desktop doesn't check.

Her first message starts the next step. From then on, the Claude Code engine on the host sends the earlier conversation to Amazon Bedrock, tool results included. `/resume` requires Claude Desktop 6.28899.6 or later.